**Q: I'm on an early discovery team looking at Alzheimer's, and I want to know which targets have the strongest backing. What would I ask Claude once Open Targets is connected, and what comes back?**

With Claude's Open Targets connector set up, a short question is enough:

```
What are the top five targets associated with Alzheimer disease?
```

The Open Targets Platform supplies a list of targets ranked by their overall association scores, along with a breakdown of the evidence across multiple data types. You can see which targets have the strongest association with the disease and which kinds of evidence support them. From that result, you can put further questions to Claude about the targets and the evidence, for example to prioritize the list further.